**Q: I care most about how a stock stacks up against its peers. What does the S&P Global earnings-preview-beta report give me there?**

Figures 5-8 of the template, in the S&P Global plugin of Anthropic's anthropics/financial-services repository, cover price and peers, all sourced to S&P Capital IQ. Figure 5 is the 1-Year Stock Price with Earnings Dates. Figure 6 plots one year of Stock Performance vs. Competitors, indexed to 100. Figure 7 is LTM P/E vs. Competitors. Figure 8 is a Competitor Comparison table listing ticker, company, market cap ($B), LTM P/E, NTM P/E, YTD % and 1-Yr %. LTM and NTM refer to the last and next twelve months. The subject company's row is marked with `class="highlight-row"` so that it stands out.